**I help maintain a Tier 1 MCP SDK. When a feature gets deprecated, is annotating our API optional, and when is it due?**

It is mandatory. Once the Model Context Protocol (MCP) specification revision in which the feature becomes Deprecated is released as Current, Tier 1 SDKs must mark the corresponding API surface deprecated in their next release, using the language's native mechanism. Examples are:

- Java: `@Deprecated`
- .NET: `[Obsolete]`
- TypeScript: `@deprecated` JSDoc
- Go: the `Deprecated:` doc convention

Where the mechanism permits, the marking references the Specification Enhancement Proposal (SEP) that deprecated the feature and the earliest removal date. The trigger is the revision's release as Current, not the date on which the SEP reaches Final.